`ListKeys` and `GetKey` are the read actions for external keys on Claude Platform on AWS. In AWS IAM, `ListKeys` authorizes `GET /v1/organizations/external_keys`, and `GetKey` authorizes `GET /v1/organizations/external_keys/{id}`. The actions for adding and deleting a key use less common verbs: `RegisterKey` authorizes `POST /v1/organizations/external_keys`, and `DisableKey` authorizes `DELETE /v1/organizations/external_keys/{id}`. CloudTrail classifies external key actions as Management events.